Every evening, a laundromat chain's back-office agent copies machine readings into the same PDF report. The developer's prompt asks `claude-sonnet-4-6` to write whatever code the job needs, so a new program gets composed nightly for a task that has not changed in a year, and each one shows up in the token count.

The better home for that code is an Agent Skill, a directory of instructions and files that Claude uses when a request matches its description. The developer writes the logic once as scripts, for example `fill_form.py` to populate the report and `validate.py` to check it, and mentions them in `SKILL.md`. Claude runs them with bash. A ready-made script provides deterministic operations, and it is far more efficient than having Claude generate equivalent code during the task, because the code stays out of context and only the script's output consumes tokens.